Priya builds intake software for a chain of physical therapy clinics. Her company signed Anthropic's Business Associate Agreement (BAA) and had its Claude API organization made HIPAA-ready. Her design called for uploading documents ahead of time, submitting a night's work as one bulk job, and letting Claude run scripts and pull pages from given links. She cannot reach any of those pieces from the new organization.

That outcome is expected. On a HIPAA-ready Claude API organization, five features are both outside the BAA and inaccessible: the Batch API, the Files API (beta), the Skills API (beta), Code Execution and Web Fetch. Priya should rebuild the workflow around what the BAA covers. The Messages API is an Eligible Service, and its web search feature is covered under versions of the BAA accepted after 4/1/26, even though Web Fetch is not.